A lab-notebook assistant on Claude Opus 5.6 wraps hundreds of instrument and analysis functions, and a typical question needs two or three. Its developer planned to write routing logic that guesses which ones to switch on each turn.

The deciding question is who picks the tools. Here Claude can work out what it needs, so tool search fits: this server-side tool lets Claude discover tools from a large library without loading every definition into context.

The other option on the Claude API, mid-conversation tool changes (beta), is for control. It suits moments when the application knows that the tool set is now different, such as a microscope being taken out of service, and states so with `tool_addition` or `tool_removal` blocks in a `system` message. It needs beta header `inline-tools-2026-09-15` or `mid-conversation-tool-changes-2026-07-01` and is not available on Claude Sonnet 5.